Anthropic's TypeScript SDK and C# SDK, each used on its own, let a request fail when it meets a `401` caused by a refreshed Linked billing access token (Claude Platform OAuth, beta). This happens in a sandbox where the customer's OAuth token comes from a credentials file and the request went out with the earlier token. Only that one request fails. Send it once more, and the new token is used.